**No downloads in the background, please**

Halima often works from a train on a tethered phone. She would like Claude Code to stop fetching new versions on its own and to update only when she decides.

The `DISABLE_AUTOUPDATER` variable turns off background auto-updates. She sets it to `"1"` under the `env` key of her `settings.json`:

```json
{
  "env": {
    "DISABLE_AUTOUPDATER": "1"
  }
}
```

On a native or npm installation, she can verify the result by running `claude doctor`. The `Auto-updates` line should read `disabled (set by env: DISABLE_AUTOUPDATER)` where it would otherwise say `enabled`.

This variable stops only the background updates, so Halima can still run `claude update` when she is back on a good connection. Blocking that command too requires the `DISABLE_UPDATES` variable instead.